**Q: I figured the on-call piece of the Rootly plugin for Claude was only a schedule lookup. Is that all it does?**

Lookup is one of three things it does. The `on-call` skill looks up Rootly on-call coverage and a person's own shifts, prepares shift handoffs, and recommends changes to coverage. For those recommendations it draws on four factors: schedule, workload, expertise and explicit availability. The slash command `/cover` is an alias for the `on-call` skill, and the plugin also offers `/handoff`, which prepares a Rootly shift handoff or incident commander handoff. The plugin is listed in the Claude marketplace on claude.com.